**Q: I've been setting `max_thinking_tokens` in the Python Claude Agent SDK to control Claude's reasoning. Is that still the right option?**

Not since version 0.1.36. That release of the Python Claude Agent SDK deprecated `max_thinking_tokens` and added a `thinking` field to `ClaudeAgentOptions`, the SDK's options object, for fine-grained control over extended thinking, meaning Claude's internal reasoning. It also introduced three `ThinkingConfig` types to go with the field: `ThinkingConfigAdaptive`, `ThinkingConfigEnabled` and `ThinkingConfigDisabled`.

Watch the precedence while you migrate. The `thinking` field took precedence over `max_thinking_tokens`, so if your options set both, `thinking` is the one that wins. On 0.1.36 or later, move your configuration to `thinking` and remove the deprecated option.